"It only says `Authentication failed`," a developer writes in the team chat. Her recipe-translation service on Azure Kubernetes Service gets a Microsoft Entra token without trouble, yet swapping it for Claude access is refused, and extra logging around the error reveals nothing.

In Workload Identity Federation, a failed exchange at `POST /v1/oauth/token` returns an opaque `401` `authentication_error`. The deny reason appears elsewhere, on the authentication history page of the Claude Console at `platform.claude.com/keys/workload-identity?tab=history`. After reading it, decode the Entra-issued token and test the four most common Azure-side causes:

1. Issuer mismatch: `iss` differs from the registered `issuer_url`.
2. Token lifetime: the token outlasts the issuer's `max_jwt_lifetime_seconds`.
3. Audience mismatch: `aud` differs from the federation rule's `audience`.
4. Claim name mismatch: the rule matches a claim absent from the token, such as `azp` against a v1.0 token.